`vault_credential.refresh_failed` is the webhook event that the Sentry triage Managed Agents quickstart in anthropics/claude-quickstarts recommends subscribing to in production. In that quickstart the Sentry credential is an `mcp_oauth` credential stored in a vault, and Anthropic refreshes it with the stored refresh token. The production notes suggest adding the event to the same webhook already registered for `session.status_idled`, so the operator learns that the Sentry OAuth grant has lapsed before the next morning's scheduled run fails.